An HTTP 400 response from `POST /v1/organizations/api_keys/{api_key_id}` in the Claude API has two endpoint-specific codes associated with it. A client handling that status on an Update API Key call can inspect `error.details.error_code` in the response body, where the value may be `workspace_api_key_limit_exceeded` or `org_api_key_limit_exceeded`. The general HTTP errors of the Claude API remain possible on this method too.